An application with a group of requests for Claude can hand them over first and collect the results afterward. It sends them to dedicated batch endpoints of the Claude API, and from then on it checks back periodically, or polls, to get the results. This way of working is called batch processing.